An admin is moving several internal workspaces to Enterprise Frontier Safeguards (EFS), starting with an IT help-desk bot and a meeting-notes summarizer. On the first workspace, the Claude Console showed a checkbox about protected health information. It appears again on the second, and she suspects her earlier answer wasn't saved.

The repeat is intended. EFS is in beta on Claude Platform, and this extra step applies to some organizations that already have access to it. The condition is having two arrangements with Anthropic together: Legacy Zero Data Retention (ZDR) and a Business Associate Agreement (BAA).

For such an organization, the Console presents the checkbox every time EFS is turned on for a workspace, and the checkbox is required. She should expect it once per activation. A workspace that handles protected health information must not be moved to EFS at all.